`/explain-map` is a slash command in oasis-b's Living World Kit Lite for RPG Maker, a plugin in the Claude marketplace. It deals with one map of the RPG Maker project at a time. As its description puts it, the command walks through that map "with its events, exits and what happens where."